OpenTelemetry export, a beta feature from Anthropic for API accounts, lets a customer follow Claude activity inside the customer's own observability platform. It covers Messages API requests and Claude Managed Agents sessions. Because the traces arrive in the platform the customer already operates, that activity appears next to the rest of the customer's systems.